An engineering team wants Claude, in Slack, to use its repositories, a plugin and a few approved domains, and to follow a short instruction about them. Claude Tag groups access like this under one name, with the instructions as an optional part, and calls the result a Bundle. Claude gets that access in a Slack channel or workspace once the Bundle is attached there, and each attachment is a Bundle target. Only Claude Enterprise organizations can use the beta Claude Tag API to attach Bundles.